On the Inspector's Events tab, the Claude Console's session viewer lists every raw event on the current thread of a Claude Managed Agents (beta) session. The order of the list is the order in which the server sent the events. Selecting an entry reveals that event's JSON. One extra view is conditional: a message that streamed while the page was open also offers a Deltas view, which shows the message's event deltas.